**How do I find Bronto monitors that broke without anyone noticing?**

Ask Claude to health-check them. The Bronto connector in the Claude marketplace lets Claude examine your existing monitors and spot the ones that have silently stopped working. A monitor is the check that catches a problem automatically, and one that fails silently gives no sign that it is no longer doing so. You can make the request in plain language, for example by asking Claude which of your Bronto monitors are no longer working. The health check applies to monitors that already exist, and it is a separate capability from creating new threshold or no-data monitors, which the connector also supports.